**Old incident-based Claude uptime numbers: gone? Any way to export the data?**

They are not gone. When Anthropic announced on December 11, 2026 that uptime on the Claude status page would be calculated from the share of successful requests in each five-minute window, it kept the earlier measure as well. Incident-based uptime, the figure derived from posted incidents, is still available on the Claude status page. As for exporting, Anthropic said that you can download the daily ranges and the monthly numbers, so both the day-by-day and month-by-month data can be taken off the page.